**`ids[]` on List Files (Claude API)**

`ids[]` is an optional query parameter of the Claude API's List Files endpoint, `GET /v1/files`, and takes an array of strings. It restricts the result set to files whose `id` appears in the list. The list may contain at most 100 entries, counted after de-duplication. `ids[]` is mutually exclusive with the pagination parameters `page` and `limit`. A response to such a request is always a single page, so its `next_page` cursor is null. Any ID that does not resolve to a visible file is silently omitted.